**New to this setup. Why would something be written under `transcripts/test-setup/` in my customer's bucket, and can it reach the real transcripts?**

That prefix is where the setup check places its probe object. The Enterprise Frontier Safeguards (EFS) Amazon S3 Terraform file for a customer-held bucket gives the transcripts role a source identity for this purpose, `anthropic-efs-transcripts-check`, whose S3 rights stop at `transcripts/test-setup/*`. Three statements define them:

- `SetupCheckWritesItsProbe` allows `s3:PutObject`, provided the request asks for `aws:kms` encryption, gives the ARN of the bucket's key and sends `If-None-Match`.
- `SetupCheckListsItsProbe` allows `s3:ListBucketVersions` for that prefix.
- `SetupCheckRemovesItsProbe` allows `s3:DeleteObject` and `s3:DeleteObjectVersion`.

Objects elsewhere under `transcripts/` fall outside this identity's S3 grants.